**Q: Honestly, my guys clock out at 5 nearly every day. If somebody forgets, why can't the payroll-prep skill in Anthropic's Small Business plugin just put in 5:00 and save me the hassle?**

The skill's anomaly rules explain why they never auto-correct. A missed clock-out has exactly one right answer, and that answer lives with the employee and the owner. A system that fills in 5:00 PM because it is the usual time produces a paycheck that looks completely normal and is wrong. Nobody catches the error, because the report shows a clean 8-hour day. The rules weigh the two costs directly: flagging the gap costs the owner ten seconds, while guessing costs someone their correct pay and costs the owner the crew's trust in the whole system.